When designing the screen that hands an end customer an enrollment link for their Claude Platform user profile, include an instruction to return to the product afterward. Nothing will bring the customer back automatically. Once the profile is linked to their Anthropic organization, they remain at `portal.anthropic.com`, because the Verification Portal has no step that sends them on to the platform.